**Q: We just fixed a broken login button. I should log that commit in CLAUDE.md so future sessions know the history, right?**

Not according to the claude-md-improver skill in Anthropic's CLAUDE.md Management plugin. Its update guidelines put one-off fixes on the list of things not to add, and their bad example is nearly your case:

```markdown
We fixed a bug in commit abc123 where the login button didn't work.
```

The explanation is brief: "Won't recur; clutters the file." The guidelines treat gotchas and non-obvious patterns differently. A standing condition, such as tests having to run sequentially because of shared database state, is worth recording because it prevents repeated debugging sessions, while a note about a single fixed bug is left out.